**No SDK available here, just a shell. Can someone show the full cURL for creating a Claude Managed Agents agent without bash or web tools?**

Post to `/v1/agents` with four headers, including the Managed Agents beta header. This request creates an agent on `claude-opus-5-6`:

```bash
curl -X POST https://api.anthropic.com/v1/agents \
  -H "Content-Type: application/json" \
  -H "x-api-key: $ANTHROPIC_API_KEY" \
  -H "anthropic-version: 2026-10-21" \
  -H "anthropic-beta: managed-agents-2026-04-01" \
  -d '{
    "name": "Restricted Agent",
    "model": "claude-opus-5-6",
    "tools": [
      {
        "type": "agent_toolset_20260401",
        "default_config": { "enabled": true, "permission_policy": { "type": "auto" } },
        "configs": [
          { "name": "bash", "enabled": false },
          { "name": "web_fetch", "enabled": false },
          { "name": "web_search", "enabled": false }
        ]
      }
    ]
  }'
```

`agent_toolset_20260401` is the built-in toolset. Its `default_config` enables tools under the `auto` policy, where a call can pause for your approval, and `configs` disables three tools by name. Export `ANTHROPIC_API_KEY` before running the command.